# Bad and Good Outcomes in lead-triage: Three Comparisons

Anthropic's Small Business plugin includes a lead-triage skill that ranks a small business owner's leads for calling. The skill contrasts wrong and right handling of several situations. Three of them are compared here.

**An owner asks "how's my pipeline?"**
The wrong handling runs full scoring and hands back a ranked list of 12 leads. The skill considers "pipeline" on its own ambiguous, since the owner might only want deal-stage totals. The right handling is for Claude to ask whether the owner wants a quick pipeline overview, meaning deal stages plus total value, or a prioritized call list for today.

**A lead shows many email opens.**
The wrong handling takes the `hs_email_open` count at face value. That field is cumulative, so opens from a year-old campaign can inflate the engagement score and make a cold lead appear hot; in the skill's example, 20 opens that are all 11 months old earn 25/25 and first place. The right handling counts only signals from the last 30 days.

**An existing customer is among the contacts.**
The wrong handling skips the lifecycle filter, and a current customer lands at #2 on the list. Calling a `Customer` or `Evangelist` as if they were a prospect is embarrassing, the skill notes. The right handling filters strictly on `lifecyclestage`, the field holding a contact's lifecycle stage, and keeps only Lead or MQL. A contact whose stage is blank stays on the list with this flag:

```
"⚠ Lifecycle stage not set — confirm this is a lead before calling."
```